**Q: I'm new to this. Once a subagent is called as a tool in Anthropic's single-agent-loop-kit, it's effectively part of the main agent, so we can stop maintaining it separately, can't we?**

No. Step 4 of the kit's skill lists this among the things the change does not fix: "The subagent still has its own prompt, its own owner and its own evals."

Calling a subagent as a tool changes only how it is reached. The main agent calls it like any other tool, gets a structured result back and stays in charge of the conversation, while the subagent keeps its own context and needs no rewrite. Folding is the kit's separate operation, which turns a subagent into a skill and tools in the main agent. The skill says to record the remaining upkeep in `PLAN.md` so it is revisited.